At a quarterly review, the operations lead of an event-ticketing platform asks which organizers Anthropic limited over the past few months. The developer retrieves each organizer's Claude Platform user profile, the record representing that end customer, and finds empty lists, although she remembers seeing a restriction on one of them.

The `enforcement_actions` field holds only open enforcement actions, which are the restrictions and bans currently on the profile. Once an action ends, it drops off that list, so a later read doesn't show it.

A history has to be built on the platform's side by storing actions as they are read. Her scheduled job can save each action's `id`, which starts with `enac_`, along with `type`, `reason`, `opened_at`, and `expires_at`. The next review can then draw on those saved rows.